Suppose the goal is a Claude Managed Agents (beta) agent called "Coding Assistant" that runs on `claude-opus-5-6` with a system prompt and an already built agent toolset, `toolset`. In the Anthropic Rust SDK the pattern has two stages: name and model first, then `.build()`, then the prompt and tool.

```rust
let params = AgentCreateParams::builder()
    .name("Coding Assistant")
    .model("claude-opus-5-6")
    .build()
    .system("You are a helpful coding assistant.")
    .add_tool(toolset);
let agent_id = client.beta().agents().create(params).await?.id;
```

The type behind both stages is `AgentCreateParams` from `anthropic::types::beta::agents`.